**Two spellings of the same message**

During a code review at a logistics firm, Wen notices that two colleagues write Claude API messages differently. One passes plain text, the other wraps the text in a list of objects. She asks whether one of them has introduced a bug.

Both are correct. An input message's `content` may be a single string or an array of content blocks, where each block has a specific `type`. A string is shorthand for an array holding one block of type `"text"`, which makes these two messages equivalent:

```json
{"role": "user", "content": "Hello, Claude"}
```

```json
{"role": "user", "content": [{"type": "text", "text": "Hello, Claude"}]}
```

Either form is valid in the `messages` parameter, including in requests to `POST /v1/messages/count_tokens`, the endpoint that counts the tokens in a Message without creating it. Wen approves both changes.